Displaying remote video, receiving raw self video and enumerating cameras take the longest traversals from the `IZoomVideoSDK` root. Remote display goes through `getSessionInfo()`, `getRemoteUsers()` and `user->GetVideoCanvas()` to `subscribeWithView()`. Raw self video also opens with `getSessionInfo()`, then continues to `getMyself()`, `GetVideoPipe()` and `subscribe(delegate)`. Camera enumeration runs from `getVideoHelper()` to `getCameraList()`, then to an `IZoomVideoSDKCameraDevice` and its `getDeviceId()`. The Zoom plugin in Anthropic's knowledge-work-plugins repository names these as the deepest paths of the Zoom Video SDK for Windows, at a maximum depth of 5.